**What happens in Claude Code when a mod my organization requires stops running?**

While the engine reports that condition, called a stop, the built-in copy of the sec-default mod refuses prompts, commands, model requests, tool calls and agents, whoever starts them. It also refuses nearly all calls that a person's plugin makes on `$`, the first argument of a hook function `($, e, next)`, reads included. The organization's other plugins keep the rest of their calls, so a hook of theirs that needs no tool or model goes on judging. What tells the person about the stop continues past the user tier, the tier holding the plugins that person installed.